**Seeing an organization's Claude API costs by day**

An organization that wants its Claude API costs broken out day by day, in US dollars, can request a report that presents them that way: USD figures aggregated into daily buckets. The request is a GET to the organization-level cost report path.

```
GET /v1/organizations/cost_report
```

The name of this operation is Get Cost Report. Its description in Anthropic's API reference opens with the tag "[Legacy]".